# Design note: keeping estimated cost apart from usage credits

**Context.** Our application runs Claude Code sessions through the TypeScript Agent SDK and shows spending from the `/usage` report. The structured report, `SDKUsageReport` (experimental, exported from Agent SDK v0.3.273), contains money figures in two places, and they measure different things.

| | `session.total_cost_usd` | `rate_limits.extra_usage` |
| - | - | - |
| Produced by | Claude Code, locally, from token counts | The server |
| Meaning | An estimate, not what the plan bills | Usage-credits spend and cap |
| Covers | The session's running totals | The billing period |
| Presence | Part of `session` | When the plan has usage credits |

**Decision 1: two cards.** The session card shows `total_cost_usd` labeled as an estimate, next to `total_api_duration_ms`, `total_duration_ms`, `total_lines_added`, `total_lines_removed` and the per-model `ModelUsage` entries in `model_usage`. Claude Code reads these from the same ledger as `total_cost_usd` and `modelUsage` on `SDKResultMessage`. The credits card shows only `extra_usage`.

**Decision 2: convert units on the credits card.** The fields of `extra_usage` are `is_enabled`, `monthly_limit`, `used_credits`, `utilization` and an optional `currency`. Amounts come in minor units of `currency`, so a USD `monthly_limit` of 5000 is displayed as $50.00.

**Decision 3: state when credits can't be used.** While `is_enabled` is `false`, usage credits can't pay for requests, and the card says so.

**Decision 4: careful wording for a missing cap.** A `monthly_limit` of `null` means the account has no spending cap of its own. The card uses that wording, because on Team and Enterprise plans the value shouldn't be rendered as unlimited.